One environment variable holds the model name for a catering company's menu-costing tool, and the developer changes it to upgrade:

```python
model = "claude-opus-5"  # Before
model = "claude-fable-5-2"  # After
```

Requests start returning 400 errors. A search of the code turns up a second model name, hard-coded for the model that gives guidance on large banquet quotes.

That second name belongs to the advisor tool, which is in beta. A request that uses it carries two model IDs: the executor's, for the model doing the task, and the advisor's own `model`, for the one advising. A Claude Fable 5.2 executor accepts no advisor other than Claude Fable 5.2 or Claude Mythos 5.2. Both IDs therefore change in the same edit: when the executor becomes `claude-fable-5-2`, the advisor's `model` is set to `claude-fable-5-2` or `claude-mythos-5-2`.